**Annotated code: a spreadsheet agent that also uses a private repository's skills**

This Python SDK example for Claude Managed Agents (beta) combines both ways of delivering skills, the reusable instruction directories built around `SKILL.md`. It assumes a cloud `environment` already exists, because self-hosted sandboxes can't mount GitHub repository resources.

```python
import anthropic

client = anthropic.Anthropic()

agent = client.beta.agents.create(
    name="Financial Analyst",
    model="claude-opus-5-6",
    system="You are a financial analysis agent.",
    skills=[{"type": "anthropic", "skill_id": "xlsx"}],  # A
)

session = client.beta.sessions.create(
    agent=agent.id,
    environment_id=environment.id,
    resources=[
        {
            "type": "github_repository",  # B
            "url": "https://github.com/org/repo",
            "mount_path": "/workspace/repo",  # C
            "authorization_token": "ghp_your_github_token",  # D
        },
    ],
)
```

**A.** The `skills` array attaches Anthropic's pre-built Excel skill. It keeps working after a repository is mounted, since attached skills and discovered skills operate together in one session.

**B.** This entry is the everyday repository mount. Together with `agent` and `environment_id`, it is all the request needs for the skills under the root `.claude/skills` directory to be scanned at session start.

**C.** `mount_path` is optional. Deleting the line would give the same result here, because the default is `/workspace/<repo-name>`.

**D.** For a private repository, the token must be able to access that repository. It is a personal access token supplied exactly as for any other mount, with no additional mechanism for skills.

One step happens outside the code. The instructions in a discovered skill have real reach through session tools such as `bash` and `web_fetch`, and they load unreviewed. If `org/repo` accepts outside contributions, read through `.claude/skills` before running the `sessions.create` call.